**Building and observing a tool-using assistant on `bedrock-mantle`**

A tool-using assistant on Claude in Amazon Bedrock depends on three things: the request features it can use, the tools it can be given, and the records it leaves. All three are described here for the `bedrock-mantle` endpoint.

Requests go to the Messages API at `/anthropic/v1/messages`. They can use thinking, prompt caching, citations, and structured outputs. Resumable Messages is also supported, as a beta feature.

Tool use is supported, and it includes five named tools: Bash, Browser use, Computer use, Memory, and Text editor. The tools classed as server-side are absent, namely web search, web fetch, code execution, and advisor. Programmatic tool calling is absent too. Similar names can mislead. The Browser use tool is available while web fetch and web search are not, and the Bash tool is available while code execution is not.

Several API endpoints that surround the Messages API are not offered here: Usage and Cost, Admin, Compliance, Models, and Message Batches. A dashboard built on the Usage and Cost endpoint, or a startup step that queries the Models endpoint, cannot be pointed at `bedrock-mantle`.

The records come from AWS services. Claude in Amazon Bedrock emits logs to CloudWatch and to CloudTrail. Anthropic recommends a rolling retention window of 30 days or longer for activity logs, for two purposes: understanding usage patterns and investigating potential issues. A team that keeps 14 days of logs falls short of that recommendation, and one that keeps 30 or 90 days meets it.